`running` and `idle` are the two Claude Managed Agents session statuses in which a client can send events. Messages are queued and processed in order. Exceptions apply to a session waiting on the client (`stop_reason: requires_action`) or paused at its budget (`budget_reached`): it takes only settle events, which resolve work already in progress. With async tools, a session waiting on the client usually takes a `user.message` too.